A concrete reporting threshold is what Claude Opus 4.8 should be given when it must both find and filter code-review issues in a single pass. Such a threshold spells out which consequences make a bug reportable and which items may be skipped, and it takes the place of qualitative terms such as "important." An example of this wording:

```text
report any bugs that could cause incorrect behavior, a test failure, or a misleading result; only omit nits like pure style or naming preferences.
```